An IT lead at a twelve-person consulting firm is asked by a partner whether the new email assistant copies everyone's inbox to some outside server and builds a searchable archive there. The firm uses Claude for Outlook, the add-in that brings Claude into the Outlook inbox and calendar, and staff connect directly to Anthropic.

The lead can give a two-part answer. First, whatever mailbox content Claude actually reads becomes part of the prompt, meaning the input sent to the model, and that prompt goes to `api.anthropic.com`. Standard API retention applies to it. Second, there is no archive: the add-in keeps no server-side copy or index of the mailbox. That second point holds for either way of connecting, so it would stay true if the firm later moved to a third-party platform such as Amazon Bedrock or Vertex AI.